**`Settings` and `HuggingFaceEmbedding` in the LlamaIndex ReAct agent tutorial**

`Settings`, imported from `llama_index.core`, receives three values in the Claude Cookbook's LlamaIndex ReAct agent tutorial (March 2024, Python). `Settings.llm` gets the Claude Opus 5.5 LLM. `Settings.embed_model` gets a `HuggingFaceEmbedding` for the model `BAAI/bge-base-en-v1.5`, with the class imported from `llama_index.embeddings.huggingface`. `Settings.chunk_size` is set to 512.

```python
from llama_index.core import Settings
from llama_index.embeddings.huggingface import HuggingFaceEmbedding
from llama_index.llms.anthropic import Anthropic

llm = Anthropic(model="claude-opus-5-5")
embed_model = HuggingFaceEmbedding(model_name="BAAI/bge-base-en-v1.5")

Settings.llm = llm
Settings.embed_model = embed_model
Settings.chunk_size = 512
```